**Parsing Claude API cache diagnostics: my code uses one branch for "no miss reason." Are the two null shapes interchangeable?**

They need separate branches. On platforms with cache diagnostics, the opt-in server-side comparison of consecutive requests, you can get either shape:

```json
"diagnostics": null
```

This says nothing diverged before the last breakpoint. It does not say the cache hit, so read `usage.cache_read_input_tokens` to learn whether tokens were served from cache.

```json
"diagnostics": {"cache_miss_reason": null}
```

This says the comparison wasn't ready. You have no verdict yet and should check the next turn. Collapsing both into "no problem" would record a pending comparison as a clean one, and would count matching payloads as proof of a hit.